A quality manager is used to seeing "Updated" at the top of her Quality Register dashboard. One day the page is offered in the chat instead, and its first timestamp is labeled "Generated." She wonders whether that is a mistake.

It follows a rule in the Claude for Manufacturing artifact style guide. "Updated" is printed only on a page that was published in that run. A published live dashboard shows a header line like this:

```html
<p class="meta">Fairview Plant · Updated Sep 1, 2026 04:12 · data as of Sep 1, 2026 03:52</p>
```

When the same page is offered in the conversation instead, the line reads *Generated [timestamp] · data as of [timestamp]*. The second clock, showing data freshness, stays in both forms. The guide attributes the rule to the plugin's `live-dashboard.md`.